A user who wants to know whether the Claude for Government deployment of Claude for Microsoft 365 (an early access Office add-in) has arrived can look in two places in Excel, Word, or PowerPoint. One is the **Admin Managed** list in Office's add-ins window. The other is the **Home** tab of the ribbon, where the control that opens the Claude pane and its **Log in** button is labeled **Claude**.